On Monday morning, a fitness app's workout-plan generator starts failing on every call to the Claude API, although nobody has deployed any code. The logs show a 401 `authentication_error`. The developer remembers choosing a 30-day lifetime for the credential about a month ago and goes looking for a way to switch it back on.

No such switch exists. After a Developer API key expires, requests made with it return a 401 `authentication_error`, and the expired key can only be deleted. It can't be turned back on.

To confirm the cause, she checks the API keys table in the Claude Console, which shows each key's expiration. To restore access, she creates a new key on the API keys page (`platform.claude.com/keys/api-keys`) and gives it to the app, for example through the `ANTHROPIC_API_KEY` environment variable that the SDK and CLI read.